Some processing activities need a privacy impact assessment (PIA) regardless of internal policy, so clearing a company's own criteria does not yet earn a PROCEED classification in Anthropic's claude-for-legal privacy-legal plugin. Claude must first continue to the mandatory assessment check in Step 3. When the company's criteria are met, PIA REQUIRED is the lowest possible result. Those criteria, called house triggers, sit under `## PIA house style` in `~/.claude/plugins/config/claude-for-legal/privacy-legal/CLAUDE.md`, and applying them is Step 2 of the use-case-triage skill.